Priya maintains the internal API client at a logistics company that uses Claude on Google Cloud's Agent Platform. She is adding two functions, one that reads a project's key and bucket settings and one that changes them, and she wants to know how many routes to define.

One route is enough. The Claude API's beta Data Controls endpoints for Google-managed projects share a single path, and the HTTP method decides what happens:

```
GET  /v1/organizations/providers/google/projects/{project_number}/data_controls
POST /v1/organizations/providers/google/projects/{project_number}/data_controls
```

GET reads the Google Cloud project's data controls, meaning its encryption keys and storage buckets. POST updates them. Priya builds the path once, filling `{project_number}` with the project's number, and has her read function send GET and her write function send POST.